**Q: We're planning a device study with Anthropic's clinical-trial-protocol skill. Once someone comes off the intervention, how long is safety tracked, and what else carries on?**

According to the skill in the anthropics/healthcare repository, adverse event monitoring continues for 30 days after the last dose, or longer for devices and long-acting agents, so a device study may need more than 30 days. Protocol Section 7.1 also keeps the participant in scheduled visits per the Schedule of Activities and continues primary and secondary endpoint assessments per protocol. Survival status is still collected if survival is an endpoint. An end-of-treatment visit is completed, and the reason for discontinuing the intervention is clearly documented in the eCRF (electronic case report form).